**Who processes your data when Claude runs through a cloud platform**

Before asking how long Claude prompts and responses are kept on a cloud platform, establish who the data processor is. That role decides whose retention rules apply, and it differs even between offerings that share a cloud provider's name.

Google Cloud hosts two Claude offerings. With Claude Models on Google Cloud (Anthropic managed), Anthropic acts as the data processor, and the retention policy matches that of the first-party Claude API at `api.anthropic.com`. Customers there can request zero data retention (ZDR), an arrangement under which prompts and responses are not stored at rest once the API response has been returned, except where needed to comply with law or combat misuse. HIPAA readiness, an arrangement that lets data be retained with safeguards for protected health information (PHI), is offered too, with requirements specific to that platform.

With Claude Models on Google Cloud (Google managed), the processor is the cloud provider. The controls that correspond to ZDR and HIPAA readiness are described in that platform's own data retention and compliance policies.

AWS shows the same split. Claude Platform on AWS has Anthropic as its processor and applies the first-party Claude API's retention policy. Amazon Bedrock does not belong in that group: there the cloud provider processes the data, and Bedrock's retention and compliance policies are the place to find equivalent controls.

A team that knows only that it uses "Claude on Google Cloud" or "Claude on AWS" therefore has to identify the exact offering before it can say which policy governs its data.